`tool_result_max_bytes` also governs connector-file entries, the extra `text` entries in a tool result that hold connector text Claude passed through a file. In a Claude Enterprise Compliance API remote session transcript, each entry is truncated to 10,000 bytes by default, and `tool_result_max_bytes=-1` returns more. Chat messages use a different parameter, `tool_result_max_chars`, whose default is 10,000 characters.